**Why a short answer cost so much**

Tomás, an analyst at a consulting firm, asked his agent to confirm twenty facts against their authoritative sources. The reply fit on one screen, so the size of the bill surprised him.

The explanation lies in how the work is shaped. Like most agent workloads, his holds a small amount of planning and judgment and a large amount of mechanical reading. Web research is the extreme case: verifying twenty facts pulls hundreds of thousands of tokens of web pages through a model, and at frontier rates that reading dominates the cost.

The orchestrator pattern in Claude Managed Agents (beta `managed-agents-2026-04-01`) targets this imbalance. Tomás keeps the frontier model as the orchestrator, which plans and synthesizes, and lists a cheaper search agent in its `multiagent` block. Those workers read the pages, so the page tokens are billed at the worker rate.